Claude Cowork, which gives Claude access to local files so it can complete tasks autonomously for non-technical knowledge work, was part of Justin Spratt's own routine at Quantium. Spratt, Executive, AI Partnerships at the Australian AI and data analytics company, told Anthropic he used it for research summaries, automated data flows and a pass across his inbox to flag what he was missing. He also called demand for Cowork enormous, saying that every CIO and CISO Quantium talked to was asking about it.